A hobbyist who builds a recipe website on a Windows laptop wants Claude Code to keep working on a task by itself until the tests pass. A friend on a Mac recommended the Ralph Loop plugin, and she wonders whether her machine needs anything installed first.

It does: Git for Windows. The Ralph Loop plugin for Claude Code runs its loop through a Stop hook, a script that blocks Claude's attempt to exit the session and feeds the same prompt back in. That hook is a bash script, `hooks/stop-hook.sh`, and according to the plugin's README it requires Git for Windows to run properly on Windows. Because the hook is what creates the repetition, she should have Git for Windows in place before starting a loop such as this one:

```bash
/ralph-loop "Try to implement feature X" --max-iterations 20
```